Passed, identified as `passed`, is a result that Security posture in claude.ai gives to a control, which is one recommended setting or practice. A control earns it by meeting its recommended value, or through an attestation (a person's recorded statement) of Completed (`completed`) or Accepted risk (`accepted_risk`) that is in effect. Because of the second route, the label alone does not show that a control is in place. An automatic or manual control with an accepted risk in effect is rated Passed even though the organization has not implemented it.